A pull request from a fork, one opened by Dependabot, or a stacked one that the crew itself opened (a `review-crew/pr-N` branch into another branch) is passed over by the job that holds the model key in the pull request review crew from anthropics/claude-quickstarts. That job handles ready pull requests from branches of the repository itself. Its token is read-only, and whatever code from the pull request it runs stays in the sandbox. In the GitHub Actions workflow `review.yml`, this job is named crew.